The marketing team at a large company wants a tool that drafts social media captions with Claude on Amazon Bedrock, and the developer assigned to it adds Anthropic's enterprise safeguards to the launch checklist. During review, a colleague mentions that the company signed a Business Associate Agreement (BAA) with Anthropic for another division. The developer assumes that this has nothing to do with captions.

It does affect the plan. Enterprise Frontier Safeguards (EFS) on Amazon Bedrock, a beta feature, is not currently available to an organization whose company has a BAA with Anthropic. The condition is about the organization, so the item comes off the checklist for this platform.

A BAA with the cloud provider is a separate matter. With or without one, EFS must not be used for traffic containing protected health information (PHI).